**Redirects, approval prompts and conflicts when Claude Code uses a custom provider address**

Claude Code won't follow a model request that gets redirected to another server, so an admin has to enter the address where requests finally land. Developers will also see an approval prompt for that address ahead of its use in an interactive terminal session, and they should be warned about it. One more obstacle can sit on the developer's computer: managed settings holding a cloud credential or custom request headers can keep Claude Code off the organization's connection. All three points concern the cloud provider base URL in the Enterprise Admin Console, for example the **Bedrock base URL** field.